SEP-1302, the Model Context Protocol (MCP) governance proposal created on 2025-08-05, makes group input optional. A person does not have to belong to an Interest Group (IG, a discussion group that collects problems) to start a Working Group (WG, a group that produces solutions), or even to start a SEP, which is an MCP proposal. Such input is welcome all the same. Forming consensus in an IG is often a good idea for justifying a new WG, and citing IG or WG support helps a SEP.